**Cleaning up after the upgrade. Are `ApiKey = null` (C#) and `option.WithHeaderDel("X-Api-Key")` (Go) dead code next to our token overrides?**

Yes, for Claude API version `2026-10-21` SDKs. In C# v13, a credential passed in a `WithOptions` modifier replaces the client's credential of any kind, so `AuthToken = token` works alone. The cloud platform clients (Bedrock, Bedrock Mantle, Foundry, Google Cloud, AWS and `AnthropicVertexClient`) are the exception: they ignore an `ApiKey` or `AuthToken` set through `WithOptions`.

In Go v2, a credential option on a request replaces the client's credential for that request:

```go
client.Messages.New(ctx, params, option.WithAuthToken(token))
```

Delete the header removal rather than changing it to `Authorization`, which would remove the token.